**Telling the API what the person who opens an action URL will do**

Each link created through `POST /v1/user_profiles/{user_profile_id}/action_urls` is tied to an action that the person opening it takes. The caller states that action in the JSON request body, which has room for exactly one parameter. In the Claude API's beta Create Action URL endpoint, that parameter is named `action` and has the type `BetaUserProfileAction`, as in `{"action": {"type": "enroll_end_user"}}`.